Mei is a data engineer about to spend a morning on database migration scripts with Claude Code. The work lives entirely in files and the terminal, and she would like this one session to have no link to her web browser while she keeps dashboards open there.

Claude Code has a Chrome browser integration, and the command line offers a switch that turns it off. Starting with `--no-chrome` disables Chrome browser integration for that session:

```bash
claude --no-chrome
```

The flag takes no value, so nothing follows it on the command line. Its scope is the session it launches, which suits Mei's case: she adds it to this morning's command and leaves it off when she starts a session where she does want the Chrome integration.